During code review, Bao notices that a colleague's chat pane wipes its history only when the reset reason equals `"clear"`. On any other reason, or when no reason is given, stale messages remain visible. The pane is part of an app on the TypeScript Agent SDK.

The reason is the optional `trigger` field of `SDKConversationResetMessage` (`type: "conversation_reset"`), the message emitted when a session's conversation is replaced without ending the session. `trigger` says what discarded the conversation: `"clear"`, `"plan_mode_exit"`, `"fresh_session"`, or `"onboarding"`. It requires Claude Code v2.1.281 or later. Reset your transcript on every `conversation_reset` message, including one where `trigger` is absent or carries a value you don't recognize. Bao's fix makes the reset unconditional and keeps `trigger` for the log.

```typescript
import { query } from "@anthropic-ai/claude-agent-sdk";

let transcript: unknown[] = [];

for await (const message of query({ prompt: "/clear" })) {
  if (message.type === "conversation_reset") {
    transcript = [];
    console.log("Reset by:", message.trigger ?? "unknown");
  }
}
```